**Hospital IT here. Why not attach our Claude Tag connector bundle once on the Slack page and skip the per-channel work?**

Because the **Slack** page is the broadest place you could put it. Its settings apply to every channel in every connected workspace, so a bundle added there would carry its connectors into channels nobody reviewed them for. Claude Tag, the Claude app that works in Slack channels, isn't covered by Anthropic's Business Associate Agreement, and a healthcare organization has to keep protected health information out of its reach. The safer pattern has two parts: add your connectors inside bundles, then add each bundle only to the approved channels that actually need it. That keeps each connector within the channels it was reviewed for.